Two leftovers survive a switch back from the admin profile of Claude Platform's `ant` CLI. One lives in the administration shell: the exported token and the unset key variable. Closing the shell undoes both, or you can keep it open, unset `ANTHROPIC_AUTH_TOKEN` and, if you use an API key, set `ANTHROPIC_API_KEY` again. The other leftover is the admin profile's credential on disk. When the next Admin API session won't need it, delete it and revoke its tokens server-side by naming the profile, for example `ant auth logout --profile admin`.